**List Tunnels with curl**

List Tunnels, the Claude API endpoint at `GET /v1/tunnels`, can be called from a shell with curl. The command sets the API version, adds the beta header that the Tunnels API requires, and passes the API key as a Bearer token in the `Authorization` header. The Tunnels API is in research preview and may change without a deprecation period.

```bash
curl https://api.anthropic.com/v1/tunnels \
    -H 'anthropic-version: 2026-10-21' \
    -H 'anthropic-beta: mcp-tunnels-2026-06-22' \
    -H "Authorization: Bearer $ANTHROPIC_API_KEY"
```